**So we've got two side projects going, a Mac desktop client and a small game, and both want live video through Zoom. Does the Zoom plugin's Video SDK skill say anything about either?**

It has a guide for each. In the Zoom plugin for Claude (anthropics/knowledge-work-plugins), the `build-zoom-video-sdk-app` skill describes the macOS Video SDK as being for native desktop apps with custom session windows, and its guide is `macos/SKILL.md`. For the game, the skill lists the Unity Video SDK, which it describes as a wrapper for game-engine integration with scene-driven UX; that guide is `unity/SKILL.md`. A "session" in Zoom Video SDK terms is a video session, not a Zoom meeting.